A code-review tool calls Claude in two ways: one service uses adaptive thinking, and another uses extended thinking. The maintainer wants both to show a short "what Claude is doing now" line, and worries that one service must switch thinking modes first.

No switch is needed. Thinking titles, the beta Messages API feature that streams such status lines, work with adaptive thinking and with extended thinking. The model requirement is Claude 4 or later. The supported list includes `claude-opus-5-6`, `claude-sonnet-5-6`, `claude-haiku-5-5` and `claude-opus-4-5-20251101`, among others.

Each service streams its request, sends the beta header `thinking-display-titles-2026-12-01`, and sets `thinking.display` to `"titles"`. With adaptive thinking on `claude-opus-5-6`, the Python SDK argument looks like this:

```python
thinking={"type": "adaptive", "display": "titles"}
```